**New secrets are applied after renewing the egress certificate. Which deployments get restarted, and in which namespaces? Self-hosted Claude Managed Agents on Kubernetes.**

Two restarts finish the renewal, one in each namespace:

```bash
kubectl -n cma-server rollout restart deployment -l anthropic.com/role=server
kubectl -n cma rollout restart deployment/cma-egress
```

The first command works in the `cma-server` namespace and restarts the servers, selected by the label `anthropic.com/role=server`. The second works in the `cma` namespace and restarts `cma-egress`, the egress gateway that proxies sandbox traffic to the internet and replaces credential placeholders with real values. Run them after you have recreated the certificate authority and the gateway key. Certificate renewal is meant for a time when no session is running.